A developer who wants to know exactly how many tokens a finished Claude API call consumed can read the answer from the response itself. With the Anthropic Python SDK, the returned message holds both the input count and the output count, shown in a form like `Usage(input_tokens=25, output_tokens=13)`. The property to read is `usage`:

```python
message = client.messages.create(...)
print(message.usage)
```

Here `client` is an `Anthropic` client, and the ellipsis stands for the normal request parameters such as `model`, `max_tokens` and `messages`.